A designed binder's interface may be hydrophobic while its free surface should not be, so the largest hydrophobic patch and a SAP-like score are given once for the binding face and once for the rest. Charge is described by pI, net charge at pH 7.4, the biggest positive and negative surface patches and the number of interface His residues, which bears on pH sensitivity. Low-complexity/poly-ion runs are noted, and aggregation-prone stretches come from a sliding-window heuristic or from Aggrescan3D, CamSol or TANGO when installed and licensed where required. These are B3, B2 and B4 in Anthropic's binder-gauntlet skill.